Before adding Word lab reports to a water-testing service, a developer opens a ticket titled "migrate code-running tool first." The service's requests use `code_execution_20250825`, while the Agent Skills quickstart examples use `code_execution_20260521`, and he assumes the two must match.

The Skills requirement does not call for that migration. Agent Skills in the Claude Messages API need code execution, and any current version of the code execution tool satisfies the need, `code_execution_20250825` included. His Python SDK call can pair the existing tool with the Word Skill:

```python
container={
    "skills": [{"type": "anthropic", "skill_id": "docx", "version": "latest"}]
},
tools=[{"type": "code_execution_20250825", "name": "code_execution"}],
```

If he later moves to yet another version, the `type` string should be the one listed on the code execution tool page of the Claude Platform documentation.